# Questions and answers: Zoom Scribe fast mode in the browser

Fast mode is the synchronous, single-file option in Zoom AI Services Scribe. The answers below reflect the `scribe` skill in the partner-built Zoom plugin for Claude.

**How long did fast mode take in practice?**
The skill reported observations from a deployed sample. An MP4 of ~17.2 MB finished in about 26 seconds, and one of ~38.6 MB took about 26–37 seconds. A ~59.2 MB MP4 completed in about 32–34 seconds on the backend.

**Did the browser always see those successes?**
It did not. Some requests with ~59.2 MB files reached the user as a frontend `504`, while the backend logs later recorded `200`.

**What does a frontend `504` with a backend `200` mean?**
The skill says to treat it as a browser/edge timeout race. The combination is not automatically a transcription failure.

**Can fast mode transcribe a browser microphone?**
It can, through pseudo-streaming. The app captures microphone audio in short chunks and uploads each one through an async wrapper around fast mode. It then polls for completion and appends the chunk transcripts in order.

**Which chunk settings are a reasonable start?**
The recommended chunk size is 5 seconds, and anything in the 5–10 second range is acceptable. The skill suggests 2–3 chunk requests in flight.

**Is pseudo-streaming suitable for production?**
The skill calls it a practical UI pattern for updating a transcript incrementally, but classes it as a fallback demo pattern rather than the preferred production architecture. It is also not a substitute for `rtms`, the plugin's skill for real-time live media.